For a lunchtime demo, Farah, a research software engineer, wants her colleagues to follow an agent in plain words: what Claude is thinking, which tool it picks and how the run ended. Her script currently prints whole Python objects that nobody can read from the back row.

In the Python Claude Agent SDK she filters the `query` stream by message class. For an `AssistantMessage`, she loops over `message.content`. A block with a `text` attribute holds Claude's reasoning, and a block with a `name` attribute is the tool being called. For a `ResultMessage`, `message.subtype` gives the final result.

```python
import asyncio
from claude_agent_sdk import query, ClaudeAgentOptions, AssistantMessage, ResultMessage


async def main():
    async for message in query(
        prompt="Add type hints to all functions in utils.py",
        options=ClaudeAgentOptions(
            allowed_tools=["Read", "Glob"], permission_mode="acceptEdits"
        ),
    ):
        if isinstance(message, AssistantMessage):
            for block in message.content:
                if hasattr(block, "text"):
                    print(block.text)
                elif hasattr(block, "name"):
                    print(f"Tool: {block.name}")
        elif isinstance(message, ResultMessage):
            print(f"Done: {message.subtype}")


asyncio.run(main())
```